`IMeetingAICompanionSmartSummaryHelper` is the Zoom Meeting SDK for Windows interface for Smart Summary, a Zoom AI Companion feature that produces AI-generated meeting summaries capturing key points, action items and decisions. To handle its events, an app subclasses `IMeetingAICompanionSmartSummaryHelperEvent`, overrides the callbacks, and registers an instance through `SetEvent`. The Zoom plugin in Anthropic's knowledge-work-plugins repository names its subclass `SmartSummaryEventHandler`.

```cpp
class SmartSummaryEventHandler : public IMeetingAICompanionSmartSummaryHelperEvent {
public:
    // callback overrides
};

// Register the handler
SmartSummaryEventHandler summaryHandler;
summaryHelper->SetEvent(&summaryHandler);
```